**Finding the TypeScript release for memory, thinking display, MCP and skills**

General availability of the thinking display setting reached Anthropic's TypeScript SDK on 2026-03-16, alongside filesystem memory tools, and both belong to release 0.79.0. Developers pairing the SDK with the Model Context Protocol SDK got dedicated MCP helper functions on 2026-01-29 in release 0.72.0. The earliest of these changes dates to 2025-10-16, when `anthropic-sdk-typescript` 0.67.0 introduced support for agent skills.